The block `{"type": "document", "source": {"type": "file", "file_id": uploaded.id}}` attaches a PDF or text document from the Claude Files API to a message. It goes in the user message's `content` list beside a `text` block holding the question. The reply is read from `response.content` blocks of type `"text"`. In this Anthropic Python SDK example, `uploaded` is the result of `client.files.upload`.

```python
response = client.messages.create(
    model="claude-opus-5-6",
    max_tokens=16000,
    messages=[{
        "role": "user",
        "content": [
            {"type": "text", "text": "List the main risks in this document."},
            {"type": "document", "source": {"type": "file", "file_id": uploaded.id}},
        ],
    }],
)
for block in response.content:
    if block.type == "text":
        print(block.text)
```